`Effort` lives under `OutputConfig` in the Anthropic Go SDK, and on Claude Opus 5.6, Claude Sonnet 5.6 and Claude Opus 5.5 it sets the depth of thinking, the internal reasoning that is always on for those models. Its default on all three is `medium`. Claude Opus 5 differs, with a default of `high`, so a Claude API request that omits `Effort` starts one way on Claude Opus 5 and another way on the newer three.